Two conditions decide who can use Anthropic's web console for managing Claude Desktop, announced in beta on September 8, 2026. First, the customer must run Claude Desktop on a third-party cloud. Second, Anthropic must set up an organization for that customer's deployment. A customer that meets both can use the Enterprise Admin Console.